The cim-builder skill, which Anthropic publishes in the Investment Banking plugin of its anthropics/financial-services repository, works through four steps to produce a Confidential Information Memorandum (CIM). Step 1 gathers source materials. Step 2 applies the standard CIM structure, a set table of contents. Step 3 drafts the document according to the skill's drafting guidelines. Step 4 produces the output.